**`limit` and `offset` inputs in the mcp-builder sample search tool**

`limit` and `offset` are the two pagination inputs of `example_search_users`, the sample tool in the Node/TypeScript guide of Anthropic's mcp-builder skill (MCP TypeScript SDK v1). Both are Zod integers. `limit` is the maximum number of results to return; it accepts 1 to 100 and defaults to 20. `offset` is the number of results to skip; it has a minimum of 0 and defaults to 0.

```typescript
limit: z.number()
  .int()
  .min(1)
  .max(100)
  .default(20)
  .describe("Maximum results to return"),
offset: z.number()
  .int()
  .min(0)
  .default(0)
  .describe("Number of results to skip for pagination"),
```